# How to receive webhook events under the MCP Events extension

These steps follow the non-normative SDK guidance in MCP SEP-3415 (Events extension, created 2026-10-05, status Final; the current specification is authoritative for later changes). The webhook receiver is the endpoint that the MCP server POSTs signed events to, and it may be a forward proxy.

1. **Have the secret in place before subscribing.** The client SDK generates a secret with the `whsec_` prefix and registers it, or the input it is derived from, with the gateway. Only then does it call `events/subscribe` with `delivery: {url, secret}`. The response contains an `id` that the server derived and that is used for routing.

2. **Answer the verification envelope.** On a first subscribe, a `verification` envelope arrives with an `id` that the receiver has never seen, so a lookup finds nothing. Try each registered secret that has no `id` bound yet. If one of them verifies the envelope, echo the challenge and bind the `id` to that secret. Keep the envelope at the receiver, because it is not forwarded to the SDK.

3. **Check every event POST.** Accept the request, read the `X-MCP-Subscription-Id` header and use it to find the secret. Verify the Standard Webhooks signature and confirm that the timestamp is fresh.

4. **Route the event.** Pass it to the subscription iterator that it belongs to.

5. **Decide what the agent does.** The client SDK surfaces the event to the agent runtime, and the extension prescribes nothing further. Depending on the agent framework, the event might be injected into the conversation context, trigger a new agent turn or wait in a processing queue. That choice is an application-level concern in all three delivery modes (webhook, push and poll).